A co-founder who is one of the account's owners misplaces her tablet at a conference and asks a colleague to end her Claude logins. His request is refused with `403` and the code `cannot_sign_out_owner`.

The Claude API's Sign Out User endpoint, `POST /v1/organizations/users/{user_id}/sign_out`, returns this error when the member is an owner or has owner permissions and the API key or token used cannot sign them out. In a Claude Enterprise organization, an API key with the `write:members` scope can, so the colleague should repeat the call with such a key.

There is one exception. If the co-founder is the organization's primary owner, no API key or token can sign her out, and the response is `400` with `cannot_sign_out_primary_owner`. The endpoint is in beta for Claude Enterprise organizations and needs the header `anthropic-beta: admin-user-sign-out-2026-10-08`.